**Q: I know plain pipes into `ant` are flaky, so I switched to process substitution: `ant beta:agents create < <(python3 gen.py)`. That's a redirect, so it's fine, right?**

No, it carries the same risk as `python3 gen.py | ant ...`. In both forms the body comes from a command that is still running. Anthropic's `ant` CLI for the Claude API looks at stdin a single time, waits 10 ms at most, and skips reading it altogether if nothing has shown up by then. Give it a body that already exists: a heredoc, `< file`, or output captured beforehand.

```sh
body=$(python3 gen.py) && ant beta:agents create <<<"$body"
```

The here-string works in bash and zsh, but it can put the body in a temp file, so avoid it when a required field is a secret.